**Q: If I ask the enterprise-search plugin about a policy, a wiki page should count as more authoritative than a chat message, right? Does that order hold for everything?**

You're right about policy, but the order changes with the question. The search-strategy skill in Anthropic's enterprise-search plugin (anthropics/knowledge-work-plugins) defines three authority hierarchies, each listed from most to least authoritative.

Factual or policy questions:
```
Wiki/Official docs > Shared documents > Email announcements > Chat messages
```

"What happened" or decision questions:
```
Meeting notes > Thread conclusions > Email confirmations > Chat messages
```

Status questions:
```
Task tracker > Recent chat > Status docs > Email updates
```

Chat messages rank last in the first two, while recent chat ranks second for status questions.